`eager_input_streaming` is the tool field that turns on fine-grained tool streaming in the Claude API, meaning unbuffered, unvalidated delivery of a tool's input as Claude writes it. Set it to `true` on each user-defined tool that needs the behavior, and enable streaming on the request as well. The input fragments come through the same Streaming messages events that standard tool use relies on.